**Can I poll `updated_at` on our Google project's Claude data controls to catch every change?**

Not every change. On the `BetaGoogleManagedProjectDataControls` object, returned by the Claude API's beta Get Google-Managed Project Data Controls endpoint, `updated_at` is the RFC 3339 time when an update last changed a control or a region's status last changed. Three events do not count:

- A region starts or stops reading `suspended`.
- Only `last_checked_at` changes, which is the time an active region last got a successful answer from Google Cloud KMS for its key.
- A retired key or bucket entry is removed.

To notice those for Claude on Google Cloud's Agent Platform, compare the `status` maps, `retired_keys` and `retired_buckets` directly.